A server that won't start after you upgrade self-hosted Claude Managed Agents from 0.15.0 or earlier might still carry an old attribution setting. Releases after 0.15.0 send session, agent, and environment IDs with all model calls to the Claude API, and the server doesn't come up while the old setting is present. Look for `inference.attribution` or `CMA_INFERENCE__ATTRIBUTION` and remove whichever you find as part of preparing the upgrade.